The official MCP Registry, a repository of community-built Model Context Protocol (MCP) servers that is currently in preview, is provided "as is" with no warranties of any kind. Its Terms of Service do not guarantee the accuracy, completeness, safety, durability or availability of the Registry, of the servers it includes, or of Registry Data (submitted servers, references to them, and data about servers and their developers). The operators are not responsible for any MCP server or Registry Data. They highly recommend evaluating each server and its suitability for the intended use case before deciding whether to use it.